**Q: Got any ready-made `claudeMdExcludes` patterns? I need a few variations.**

Three cover most cases in Claude Code, where `claudeMdExcludes` lists CLAUDE.md files that should never load:

* `"**/packages/*/CLAUDE.md"` drops the CLAUDE.md of every package and keeps the root one.
* `"**/packages/legacy-*/**"` drops everything for packages whose names match `legacy-*`, rules files included.
* `"/home/user/monorepo/legacy/CLAUDE.md"` drops a single file, named by its absolute path.

The first two start with `**/` because patterns are matched against absolute file paths, and that prefix lets a relative-style pattern match anywhere in the tree. The third is already absolute, so it needs no prefix. None of these patterns can skip a managed CLAUDE.md file that your organization deploys.